FastMCP 3.x is the Python framework that the `build-mcp-server` skill recommends for remote MCP servers. It is installed with `pip install fastmcp`. A server object is created with a name and instructions, tools are plain functions marked with the `@mcp.tool` decorator, and `mcp.run` starts the HTTP transport on port 3000.

```python
from fastmcp import FastMCP

mcp = FastMCP(
    name="my-service",
    instructions="Prefer search_items before calling get_item directly — IDs aren't guessable.",
)

@mcp.tool(annotations={"readOnlyHint": True})
def get_item(id: str) -> dict:
    """Fetch a single item by its ID."""
    return upstream_api.get(id)

if __name__ == "__main__":
    mcp.run(transport="http", host="0.0.0.0", port=3000)
```